**curl command to fetch a CMEK key config from api.anthropic.com?**

Set `EXTERNAL_KEY_ID` to the config's ID and `ANTHROPIC_API_KEY` to your key, then run:

```bash
curl https://api.anthropic.com/v1/organizations/external_keys/$EXTERNAL_KEY_ID \
    -H 'anthropic-version: 2026-10-21' \
    -H "Authorization: Bearer $ANTHROPIC_API_KEY"
```

This calls the Claude API's Get External Key endpoint, `GET /v1/organizations/external_keys/{external_key_id}`. The API key travels as a Bearer token in the `Authorization` header, and the version header is set to `2026-10-21`. A 200 response holds an `ExternalKey` object, the CMEK external key config with that ID in your organization. Claude Platform on AWS and Google Cloud (Anthropic managed) use different hosts and different authentication, so this command is for `api.anthropic.com`.